The `financial-statements` skill, part of the finance plugin in Anthropic's knowledge-work-plugins repository, finishes its list of six reclassifications with three items. For discontinued operations, it says to reclassify their results to a separate line item. Equity method adjustments record the share of investee income or loss for equity method investments. Segment reclassifications ensure that transactions are properly classified by operating segment.